**Can I drop `WithHeaderDel("Authorization")` in Go?**

*I never call `option.WithAPIKey`. I only set `X-Api-Key` with `option.WithHeader` for our gateway, so deleting `Authorization` looks like dead code.*

Keep it. In the Anthropic Go SDK for API version `2026-10-21`, a key found in `ANTHROPIC_API_KEY` is sent as `Authorization: Bearer <key>`. Wherever that variable is set, the deletion stops that key from going out beside the header you set:

```go
client := anthropic.NewClient(
	option.WithHeader("X-Api-Key", apiKey),
	option.WithHeaderDel("Authorization"),
)
```

The hand-set header doesn't reach everything. `environments.WorkPoller` and `environments.EnvironmentWorker` are given their own key, so their requests leave your `X-Api-Key` out.